**The Claude Code sandbox keeps Claude Code's program read-only**

The Claude Code sandbox on macOS and Linux was changed in version 2.1.346 (December 11, 2026) to keep Claude Code's own program read-only. This matters for projects that install Claude Code or the Agent SDK as a package. In such a project, update that package outside the sandbox, and run this command outside the sandbox too:

```
npm ci
```